**Install name substitution in MCP tunnel repairs**

The install name is what a Claude Enterprise MCP tunnel was installed under, and the repair instructions write it as `mcp-tunnel`. An install with another name swaps its own name in wherever `mcp-tunnel` appears in its steps and commands, and the swap carries over to linked documentation pages as well. Two further defaults hold unless a step states something different: Helm commands use `values.yaml`, and Docker Compose commands are run from the install's deployment directory.